**Q: My prospect's IRA appears in both a PDF statement and a CSV export. Which part of the intake workflow is supposed to catch that?**

The main Claude session is. In the prospect-intake skill of Anthropic's Claude for Financial Advisors plugin, each `statement-extract` subagent reads exactly one file, so it cannot tell that an account in one file is the same account as one in another. The skill's own example is an account in file 3 that matches an account in file 7. Duplicate detection across the set and the single consolidated view therefore stay with the Claude session that dispatched the subagents, which assembles both from the records they return.